**Replay protection for Zoom webhooks**

To stop an old webhook request from being accepted when it is sent a second time, a Zoom webhook handler should turn away any request whose timestamp is stale. That means validating two headers instead of one, according to the Common Issues guide in the partner-built Zoom plugin for Claude in Anthropic's knowledge-work-plugins repository. The timestamp header to check is `x-zm-request-timestamp`, and it is validated together with the signature header, `x-zm-signature`.